**Questions and answers: prompt events and bug-fix time in Claude Code telemetry**

These answers describe the pseudocode and advice in the Claude Code ROI guide from Anthropic's claude-code-monitoring-guide repository.

*What does it take to record what developers typed?*
Claude Code's `claude_code.user_prompt` events arrive through OpenTelemetry logs. The guide says that capturing the actual prompt content requires `OTEL_LOG_USER_PROMPTS=1`. Its example query pulls four fields for the last 30 days: `user.account_uuid`, `prompt`, `prompt_length` and `event.timestamp`.

*How are prompts used to measure bug fixing?*
The pseudocode loads resolved-bug data from Jira and joins it with Claude Code usage. Usage is treated as bug-related if the prompt contains "bug", if it contains "fix", or if the session's issue ID matches one in the Jira data.

*What number comes out?*
MTTR, computed here as average resolution time, is calculated for bugs with and without Claude's assistance, and the two are divided:

```
mttrWithClaude = avg(bugData.resolutionTime where bugData.issueId in claudeUsageForBugs.issue_id)
mttrWithoutClaude = avg(bugData.resolutionTime where bugData.issueId not in claudeUsageForBugs.issue_id)
improvementRatio = mttrWithoutClaude / mttrWithClaude
```

*Will another team's usage look the same?*
Not necessarily. The guide names four factors that shape usage patterns: team collaboration (individual work versus pair programming with Claude), project phase (initial development, maintenance or refactoring), workflow complexity (simple bug fixes versus architectural reviews), and developer preferences (some people use "ultrathink" for complex analysis, while others favor iterative conversations).

*What should be done with the telemetry?*
The guide recommends treating it as input to the organization's specific value assessment framework.